**A ticket from early 2025 in our backlog reads "Claude 2 deprecated, bump to 2.1." Would that have solved anything?**

No, because Claude 2.1 was covered by the same announcement. On January 21, 2025, Anthropic announced the deprecation of three models together: Claude 2, Claude 2.1, and Claude Sonnet 3. Switching from Claude 2 to Claude 2.1 would have moved you from one deprecated model to another, and Claude Sonnet 3 would have been no better as a target. Rewrite the ticket to pick a model outside that group. The Models API can query which models are available.